Before a game studio's backend engineer installs any new tool, he writes down two things for his team's setup notes: what parts it contains and where those parts run. This week a colleague has asked for a way to work with the studio's Spanner data in plain English, and the engineer needs both answers.

The colleague's suggestion is the Spanner plugin in the Claude Marketplace, which lets users connect to and interact with Spanner data using natural language. Under "What's included" on the plugin's page, a single component appears. It is named Spanner, its type is Connector, and it is marked "Runs on your computer."

His notes can therefore be short. The Spanner plugin contains one component, a Spanner connector, and that connector runs on the computer of the person using it.